**Q: I maintain a marketplace. Is `plugin.json` the only place dependencies can go?**

No. A Claude Code plugin's dependencies can also be declared in its marketplace entry, which is the plugin's object inside the `plugins` array of `.claude-plugin/marketplace.json`:

```json
"plugins": [
  {
    "name": "deploy-kit",
    "source": "./deploy-kit",
    "dependencies": [
      { "name": "audit-logger", "marketplace": "your-shared-marketplace" }
    ]
  }
]
```

This entry says that `deploy-kit` depends on `audit-logger`, resolved in `your-shared-marketplace`. Because that is a different marketplace, Claude Code installs the dependency only if your `marketplace.json` lists `your-shared-marketplace` in `allowCrossMarketplaceDependenciesOn`. A user who already has `audit-logger` installed and enabled at the same scope isn't subject to that check.